An office manager at an architecture firm wants Claude to prepare the same project recap each week without being asked. His firm pays for a Team plan, and he assumes that automatic repetition must be reserved for larger customers.

It isn't. Scheduled tasks, which run saved instructions on a recurring basis or on demand, come with every paid Claude plan: Pro, Max, Ultra, Team, and Enterprise. They work both in Claude Cowork and in the new Claude experience, the version that combines chat and Cowork.

One condition applies to organizations like his. On Team and Enterprise plans, admins control access to Cowork through the admin toggle. If the office manager can't reach Cowork, his firm's admin is the person who decides whether it is turned on.